**Our internal standard is OAuth for every service, including the worker for our self-hosted Claude Managed Agents environment. Can Claude Platform on AWS fit that?**

It can't, as OAuth authentication is not supported on Claude Platform on AWS. Requests authenticate in one of two ways: SigV4, the request signing used with AWS IAM credentials, or an API key.

Your self-hosted worker has the same pair of choices. It authenticates with AWS IAM (SigV4) or with an API key that was generated in the AWS Console. Watch out for the environment key, which is one of the points where this platform departs from first-party Claude Managed Agents. An environment key generated in the Claude Console doesn't work against the Claude Platform on AWS endpoint, so a worker can't use it as its credential.